**Q: I built something on the Claude Code SDK a while back. Now I keep seeing "Claude Agent SDK" everywhere. Is that a separate product, or just a new label I can ignore?**

Neither description is quite right. The Claude Code SDK is now the Claude Agent SDK, so it is the same product line under a new name. You shouldn't ignore the change, though, because moving over involves breaking changes, meaning changes that can stop existing code from working until you update it.

Anthropic describes those changes in a migration guide at https://docs.claude.com/en/docs/claude-code/sdk/migration-guide. Read it before you switch your project. For TypeScript, the Claude Agent SDK's npm package is `@anthropic-ai/claude-agent-sdk`.